An engineering manager, Rafael, is helping to decide who gets which Claude tools at launch. One camp wants everything opened to everyone, and another wants to hold everything back until reporting is ready.

The Access decision in Claude Enterprise is made per group, so there is a middle path. Pluto, the example company in Claude Academy's Claude Enterprise course, gives Claude chat and Claude Cowork to every group, which puts Claude in every unit's daily work. Claude Code goes to Engineering and Platform first, and connectors are scoped per group. Pluto's regulated payments-eng group waits for Claude Code until visibility reporting is in place, and its connectors are read-only. Holding back Claude Code and write-access connectors for that one group protects Pluto's no-escalation constraint without significantly impacting adoption.

Rafael proposes listing products and connector scope group by group in the same way.